**Sharing recorded responses with a contractor**

An engineering team records model responses, thinking included, and hands them to an outside contractor who calls Claude from a separate account. Whether the recorded thinking is usable there comes down to one question: is the contractor's account linked to the one that produced it? If it is linked, the thinking works, and if it is not, it doesn't. This rule applies to the thinking blocks of Claude Haiku 5.5, which function only in their originating account or a linked account.